**The OAuth security stance of MCP Inspector v2: servers under test are untrusted input**

The MCP Inspector (v2) is a developer tool for connecting to Model Context Protocol servers, including servers that nobody has vetted. It therefore handles whatever a server under test sends as hostile input, which it escapes, sandboxes or bounds. Text bound for a terminal has its control characters escaped, MCP Apps are confined to a sandboxed frame, and work whose size the server controls is capped. OAuth requests that a server can steer are also kept away from cloud metadata services.